**Disclaimers for AI-generated legal summaries**

Disclaimers or legal notices belong in any production deployment of legal summarization built on the Claude API. They should clarify two points: that the summaries are generated by AI, and that legal professionals should review them. The reason is liability, since errors in a summary could expose the deploying organization or its clients to legal consequences. Understanding the legal implications of such errors is part of preparing the solution for production.